Lucía is designing the table that will save staff conversations for a bookshop chain's back-office assistant. She wonders whether she must rebuild or reconcile the history after each reply, or can simply save what she has.

For `MerchantAgent.stream_turn`, in the `merchant_agent_runtime` package of Anthropic's `commerce-agents` repository, she can save it directly. The `messages` argument is the conversation so far, ending with the message from the operator, the staff member using the portal. The turn appends to that same list in place: first its context (store context, memory facts, clock) as a system message, then its assistant messages and tool results. Nothing earlier in the list is edited, so the host stores the list as is.

One condition applies: a model before 5.5 gets a different loop, which sends the context as a second system block and compacts long lists.